The developer of a chess-coaching app wants a "show me how you got there" panel that displays every word Claude considered before recommending a move. Inspecting the response, the developer cannot find a full transcript of that reasoning.

No such transcript is returned. With thinking on Claude Platform, where Claude works through a problem before answering, the Messages API returns `thinking` content blocks ahead of the answer. A thinking block holds either a summary or no text at all. It never holds the raw thinking.

The panel can be built on the summary. Text is hidden by default, and setting `display` to `"summarized"` fills each thinking block with a readable summary at the same cost:

```python
thinking={"type": "adaptive", "display": "summarized"}
```

In the Python SDK, the app reads `block.thinking` when `block.type` is `"thinking"` and takes the recommended move from the `text` block.